Magnific, the AI creative platform based in Málaga, Spain, cleared Claude internally on the strength of two things. The first was zero data retention. The second was the option to run Claude on Vertex AI through Magnific's existing Google Cloud agreement. Together they cleared Legal, the company's data protection officer and Finance, as Anthropic's case study on Magnific reports.